**Can design-space-explore pull my Fusion model from a server, or does it have to be open on my machine?**

It has to be open on your machine. In the design-space-explore skill of Claude for Manufacturing, the Autodesk Fusion connection is desktop only. It acts on the open document through command-based operations on live geometry. There is no server-side fetch path, so the skill cannot retrieve a model remotely, and if the document is not open on the user's machine there is nothing for it to act on. Opening the base model in the Fusion desktop app is therefore part of the first step of the skill's workflow, connecting to the CAD environment.